`sshHostAllowlist` is the Claude Desktop key that decides which SSH hosts are allowed, and it can keep new sessions from using the AWS profile on one particular host. Leave that host's name off the list and make sure that no wildcard in the list matches it. Claude Desktop then refuses new SSH sessions and connections under that name, so no new session signs in to Amazon Bedrock with that host's profile. Don't count on the change to end a Claude Code engine that is already running there.